To read a connected Slack workspace's Claude Tag settings from Terraform, there are two possible views: what the workspace has stored, and what actually applies in it. A workspace qualifies whether the organization connected it directly or by way of its Slack Enterprise Grid. The Anthropic Terraform provider offers both views through the data source `anthropic_beta_claude_tag_slack_workspace`, and the `include_inherited` argument selects the second one.

```hcl
data "anthropic_beta_claude_tag_slack_workspace" "applied" {
  id                = var.workspace_id
  include_inherited = true
}
```